A backend developer at a logistics firm wrote a small HTTP client to send queries to the company's warehouse. His token is in place, yet his calls are rejected, and he notices that his client never says what program it is.

The snowflake-api skill in Anthropic's claude-tag-plugins repository lists, in its Snowflake SQL API v2 reference, the headers required on every request:

```
Authorization: Bearer ${SNOWFLAKE_TOKEN}
Content-Type: application/json
Accept: application/json
User-Agent: <name>/<version>
```

The last line is the one he left out. According to the reference, `User-Agent` is required, and requests without one are rejected. He fills in `<name>/<version>` with his client's name and version and sends all four headers on each call to `https://${SNOWFLAKE_ACCOUNT}.snowflakecomputing.com`, including status polls and cancellations as well as submissions.